**A coordinator agent of ours delegates to a researcher subagent and also kicks off workflows. If the session has `async_tools` enabled, is only the coordinator affected?**

The setting reaches further than the coordinator. In Claude Managed Agents (beta), a session's `async_tools` setting, which lets an agent keep working while its tool calls run, covers the primary thread, the subagents and the threads of workflow runs.

The model requirement is just as wide. The session's own agent, your coordinator, needs a model that supports async tools. Each predefined agent that it lists for subagents or workflows needs a supported model too. Before you create the session, check the researcher's model and the model of every agent listed for workflows, along with the coordinator's.